An orchard's irrigation assistant on `claude-fable-5-2` should be able to open valves only during watering windows. The home-made approach adds and deletes the valve function in the request's tool list as windows open and close, and every flip wipes the prompt cache for the whole conversation, because `tools` comes first in the cached prefix.

Mid-conversation tool changes, a beta feature of the Messages API, solve this. The developer declares the full tool set in `tools` once and never edits the array. A `role: "system"` message containing a `tool_removal` block withdraws the valve tool, and one containing a `tool_addition` block offers it. Each change applies from its position onward, and the cached prefix survives.

The request must carry a beta header, either `inline-tools-2026-09-15` or `mid-conversation-tool-changes-2026-07-01`. On platforms that accept both, such as the Claude API, `inline-tools-2026-09-15` is the one to send.